HTTP `503` belongs in any Plugins API client's handling of an unavailable customer-managed encryption key. For a Claude Enterprise organization, the outage normally produces `null` encrypted fields on reads and lists. It produces `400` with `cmek_key_disabled` or `cmek_key_network_blocked` on archive downloads, creates, version creates, and served-version changes, and it can produce `400 cmek_key_disabled` on library-marketplace deletes. Each of those requests can return `503` as well. Restoring the key clears these effects.